Tomás is the organization owner for a permits office that uses Claude for Government. Some of his staff are in both the Reviewers and the Clerks directory groups, and they keep getting the Clerks settings. He has searched his organization's pages for a way to put Reviewers first and found none.

What he needs is the group priority order. When a person belongs to several groups, only the highest-priority group that has any configuration applies. A tenant administrator sets that order on the Identity and access page, and it cannot be reordered at the organization level.

Tomás therefore asks a tenant administrator to move Reviewers above Clerks. Reordering can change which group applies to other people with both memberships, and the settings of the group that loses out, including locked ones, stop applying to them.